**A colleague told me GDPR gives you 72 hours to tell every affected person about a data breach. Is that how Anthropic's legal plugin explains it?**

Not quite. In the `compliance-check` skill of Anthropic's Legal Productivity Plugin, the 72-hour limit applies to notifying the supervisory authority, and the clock runs from becoming aware of a personal data breach. Affected individuals fall under a different rule in the skill's summary of the GDPR (General Data Protection Regulation): they must be notified "without undue delay if high risk". So the authority has a fixed 72-hour deadline, while notice to individuals depends on high risk and has no hour count in the skill. The skill does not provide legal advice and recommends verifying current requirements.